Hannah runs a server that hands product manuals to an AI support tool. The tool asks for the same manual again and again, and she has considered appending a note such as "good for an hour" to the text.

The Model Context Protocol (MCP), version 2026-07-28, has a field for this. `ttlMs` is a number on cacheable results, inherited from `CacheableResult` by `ReadResourceResult` (the result of `resources/read`) and `ListResourceTemplatesResult` (the result of `resources/templates/list`). It is the server's hint for how long, in milliseconds, the client MAY cache the response before re-fetching, and its semantics are analogous to HTTP `Cache-Control` max-age.

For one hour, Hannah sets `"ttlMs": 3600000` in the result. The unit is milliseconds, so 3600 would mean only 3.6 seconds. The value is a hint, and caching remains optional for the client. The field is required on both result types.